A brewery group's Python tool writes tasting notes, and one personal key scoped to the organization reaches several workspaces. The developer has been building a fresh client for each call just to choose where the call goes.

The Claude Python SDK can name the workspace on the call itself. Pass the `anthropic-workspace-id` header through `extra_headers` in `client.messages.create`:

```python
client = Anthropic()  # reads ANTHROPIC_API_KEY

message = client.messages.create(
    model="claude-opus-5-6",
    max_tokens=1024,
    messages=[{"role": "user", "content": "Hello, Claude"}],
    extra_headers={"anthropic-workspace-id": "wrkspc_01AbCdEfGhJkLmNpQrStUvWx"},
)
print(message.content)
```

The header here applies to this one request, so a single client can send the next call to another workspace ID. An organization-scoped Developer API key requires the header on every Claude API request. With a key scoped to one workspace, `extra_headers` can be dropped.